`BetaSystemMessageParam` takes the place of `SystemMessageParam` on the beta path of the Anthropic C# SDK. Both types stand for a mid-conversation system message, which is a system instruction added to the message list of a Claude API conversation after it has started. Code on the beta path uses the `Beta` name, while code on the regular path uses `SystemMessageParam`.